Printing a very long log through the bash tool returns only its first 8000 characters in Anthropic's Python orchestration mode example (Claude API, `claude-opus-5-6`), followed by the marker "(truncated at 8000 chars)". The count applies to stdout and stderr concatenated, with stdout first. At the opposite extreme, a command that prints nothing comes back as "(no output)". The cut exists to keep a runaway command from flooding the context window, and its size comes from one constant:

```python
TOOL_RESULT_MAX_CHARS = 8000
```